Olusegun's TypeScript worker starts cleanly after a deploy, passes its startup checks, and then crashes twenty minutes later when the first job calls Claude. The Google credentials on the machine were misconfigured all along, and he would rather learn that at boot.

His worker uses `AnthropicGoogleCloud` from `@anthropic-ai/google-cloud-sdk`, the SDK for Claude Models on Google Cloud (Anthropic managed), with no `project` option, no `ANTHROPIC_GOOGLE_CLOUD_PROJECT` variable and no `baseURL`. In that case the GCP project is resolved lazily from the Google credentials, so a problem may only surface with the first request. Awaiting `client.ready` makes the client fail fast on misconfiguration:

```ts
const client = new AnthropicGoogleCloud({
  workspaceId: 'wrkspc_...',
});

await client.ready;
```

Placed in the startup code, that line moves the failure to boot time.